**Names and paths that link the Field monitor files in Claude Managed Agents**

Several values in the Field monitor quickstart exist to refer to something else, and following them shows how this Claude Managed Agents template fits together.

The chain starts in `deployment-weekly-field-digest.yaml`, the file that runs the agent on a schedule under the name `Weekly field digest`. It holds two relative paths: `agent: "./agent.md"` identifies the agent definition, and `environment_id: "./environment.yaml"` identifies the environment. A third key, `vault_ids`, is present with an empty list, `[]`.

Inside `agent.md`, the next link is a name rather than a path. The agent reaches Notion through an MCP server, which it declares and then mentions again:

```yaml
mcp_servers:
  - name: notion
    type: url
    url: https://mcp.notion.com/mcp
tools:
  - type: agent_toolset_20260401
  - type: mcp_toolset
    mcp_server_name: notion
```

The entry under `mcp_servers` gives the server the name `notion`, marks it as `type: url`, and supplies the address `https://mcp.notion.com/mcp`. The `tools` list has two items. The first, `agent_toolset_20260401`, consists of a type alone. The second, `mcp_toolset`, carries `mcp_server_name: notion`, which matches the `name` declared above it. The URL appears once, in the server declaration, and the toolset entry refers to the server by that name.

One more label records the template that the agent comes from. The frontmatter of `agent.md` ends with a `metadata` block containing `template: field-monitor`.